**Q: How does the anthropics/healthcare clinical trial protocol template want revisions tracked? We're about to amend a protocol that has already been approved.**

FDA-Clinical-Protocol-Template.md, bundled with the clinical-trial-protocol skill, sets two practices. With every revision, the version number and date in the footer of each page should be updated. When changes are made to an approved and "final" protocol, as in your case, the protocol amendment history should also be maintained, and the template points to its Section 10.4 for that.

Its reasoning is that version control is important for tracking protocol development, revisions and amendments. The template also calls it necessary to ensure that all staff conducting the study use the correct version of the protocol.